**Q: Where does the actual tool output go once my MCP task finishes? There was no `content` in the handle I gave Claude Code.**

It goes in your `tasks/get` response. Set `status` to `completed` and place the normal `tools/call` result in a top-level `result` object. Claude Code hands that result to Claude:

```json
{
  "resultType": "complete",
  "taskId": "build-7f3a9c2e",
  "status": "completed",
  "createdAt": "2026-10-22T14:03:07Z",
  "lastUpdatedAt": "2026-10-22T14:09:41Z",
  "ttlMs": null,
  "result": {
    "content": [{ "type": "text", "text": "Build succeeded: 212 files, 0 warnings" }]
  }
}
```

A `completed` status doesn't guarantee that Claude sees a success. If the `result` object contains `isError: true`, Claude Code reports the outcome as a failure.